# Readiness Checklist Before Enabling Memory Stores on Your Own Workers

Use this list when a Claude Managed Agents self-hosted environment is about to serve sessions with memory stores attached. A memory store holds an agent's lasting memories as files; the worker is your process that claims work items and mounts those files in the sandbox.

1. **Is the team comfortable with a beta?** Memory stores in self-hosted sandboxes have beta status on the Claude API. The beta header is `managed-agents-2026-04-01`.

2. **Does the worker support mounting?** Two options qualify. One is the `ant` CLI at version 1.33.0 or newer. The other is `EnvironmentWorker`, from the Python, TypeScript, or Go SDK.

3. **Who launches the worker?** Where your own code does, pass the work item's secret along to the worker. Mounting memory stores requires it.

4. **Is the filesystem POSIX?** It has to be. Remove Windows machines from the pool: they are not supported, because the worker depends on `O_NOFOLLOW` to open memory files.

5. **Does the volume distinguish letter case?** Anthropic recommends that it does. Otherwise two memories such as `Notes.md` and `notes.md` collide. Default macOS volumes ignore case, so the collision occurs there.

6. **Is the retention behavior understood?** Managed Agents falls outside zero data retention (ZDR) eligibility, apart from self-hosted Managed Agents under Legacy ZDR. A session is a stateful resource, and its transcript remains until you delete it.